Generator-verifier is a multi-agent coordination pattern, described by Anthropic, that runs two roles in a loop. The generator receives a task, produces an initial output and passes it to the verifier. The verifier checks the output against the required criteria and either accepts it as complete or rejects it with feedback. Rejection sends the feedback back to the generator, which uses it for a revised attempt. The loop ends when the verifier accepts the output or the maximum number of iterations is reached.